`client.beta().vaults()` and `client.beta().environments()` share a prefix because every Claude Managed Agents method in the Rust `anthropic` crate hangs off `client.beta()`, where `client` is the SDK client. Managed Agents is a beta feature, and these methods attach the required beta header themselves. The call below creates an environment from an `EnvironmentCreateParams` value named `params`, with no header code around it.

```rust
let environment_id = client.beta().environments().create(params).await?.id;
```